**Knowing whether the Slack rollout worked**

Ines runs operations at a furniture company. She has just finished switching on the company's AI teammate in Slack and wants proof that it works before she announces it. So far she has connected only the support tool, with no code repositories.

She is verifying Claude Tag, which is Claude working in a team's Slack channels on Team and Enterprise plans. Verification happens in Slack itself, in a channel she added Claude to at launch or in any other channel of the workspace she paired.

There are three checks. The first, that Claude responds to a mention, is run right after launch. The other two apply only to what was connected: one for a tool connected with Claude's own account, and one for GitHub. Ines runs the response check and the tool check, and leaves the GitHub check until she connects GitHub.